**Tool call events are the signal to act**

A tool call's own event, such as `agent.custom_tool_use`, tells the client to handle that call in a Claude Managed Agents (beta) session with async tools, where the agent works on while calls are open. The client keeps an event stream open and reads these events from it. Neither `session.status_idle` nor a webhook is a dependable substitute. Other work holds the session in `running`, so the idle event or the webhook for the call might never come, and the call would go unanswered.